Letting Claude send `POST` to a host it can already read from, and reversing whether Claude may reach that host at all, are not equally small edits in Claude Tag. The first needs only a new methods list in `match`. The second, going from allow to block or from block to allow, calls for additional fields. When a Bundle's rule should cover different requests, the operation to use is the domain entry update in the Claude Tag API, a beta restricted to Claude Enterprise organizations.